Mei is configuring a request in her HTTP client so that her operations team at a furniture retailer can remove Artifacts on demand. The URL and method are filled in, and she is staring at the empty headers tab.

For the Claude Compliance API's Delete Code Artifact endpoint, `DELETE /v1/compliance/apps/code/artifacts/{artifact_id}`, there are two listed headers, both strings: `anthropic-version`, and `x-api-key`, which is optional. A request can leave `x-api-key` out, as this one does, sending the compliance key as a Bearer token:

```bash
curl https://api.anthropic.com/v1/compliance/apps/code/artifacts/$ARTIFACT_ID \
    -X DELETE \
    -H 'anthropic-version: 2026-10-21' \
    -H "Authorization: Bearer $ANTHROPIC_COMPLIANCE_API_KEY"
```

Mei can copy those header names and values into her client. She should avoid testing against an Artifact anyone wants to keep, because the call permanently deletes the Code Artifact and all its versions.